For a marketing agency's dashboard, a developer wants a "Files" tab on each campaign job, showing the files that belong to that one agent run. So far the PHP backend scans the agent's chat replies for anything resembling a filename, which is unreliable.

Claude Managed Agents lets the backend ask directly. Each run is a session, and the Claude PHP SDK lists a session's files through the beta files call. Two arguments matter: `scopeID` takes the session ID, and `betas` carries the `managed-agents-2026-04-01` beta.

```php
$files = $client->beta->files->list(
    scopeID: 'sesn_abc123',
    betas: ['managed-agents-2026-04-01'],
);
```

Replace `sesn_abc123` with the ID of the session behind the campaign job. The call is on `$client->beta->files`, and the entries arrive in `$files->data`, each with an `id` such as `$files->data[0]->id`.